**Hosted MCP server, tools only: must my app run an MCP client?**

*A vendor hosts a Model Context Protocol (MCP) server at a public URL, and all I want is for Claude to call its tools. A teammate says I need the MCP helpers in the Anthropic TypeScript SDK.*

For this case you don't. The Claude API has an `mcp_servers` parameter that lets Claude connect directly to remote MCP servers, and it suits your situation: the server is reachable by URL and you need only tools.

The SDK's MCP helpers, imported from `@anthropic-ai/sdk/helpers/beta/mcp`, are the right choice when any of these applies:

- The server runs locally.
- You want MCP prompts.
- You want MCP resources.
- You need more control over the MCP connection.

If you later want that vendor's prompts or resources as well, switch to the helpers.